**Running codebase exploration on a lower-cost model in Claude Code**

To have Claude Code explore a codebase on a lower-cost model, write your own subagent with Haiku as its model and save it at user level (`~/.claude/agents/`) or project level (`.claude/agents/`). Giving it the built-in agent's name makes it replace that agent while keeping its own `model` field. The two frontmatter lines that matter are:

```markdown
name: Explore
model: haiku
```

From Claude Code v2.1.349, a self-hosted runner with `--trust-workspace false` ignores project subagents with built-in names, so a project-level `Explore` has no effect there.